**Q: I summed seven daily plugin reports and compared them with a one-week range query. The distinct user numbers don't match. Which is off?**

Your sum is the likely culprit, since someone active on several days is counted once per day. In range-rollup mode (a request with `starting_date`) on the Claude API's `GET /v1/organizations/analytics/plugins`, addable counters are summed across days, but a distinct count is never summed where summing could double-count.

Depending on the field, the range value is recomputed exactly over the window, approximate with typical error under 2%, null, or an exact per-day sum for creation-event counts, whose per-day values cannot overlap. `distinct_user_count` and `install_count` are recomputed as exact distinct counts over the window.